**Autocomplete shows no "MessageStop" picker on my Claude stream event**

*I typed `streamEvent.TryPickMessage` in my C# editor, hoping to find something for the message stop event, and got no suggestions. Am I looking at the wrong type?*

If `streamEvent` is a `RawMessageStreamEvent`, the type that the Claude API C# SDK gives you for each streaming event, it is the right type and the name is what's off. There is no `TryPickMessageStop`. The method you want is `TryPickStop`.

The TryPick methods, which pick out one kind of event, are named with the `Message`/`Raw` prefix dropped. Take care not to grab `TryPickContentBlockStop` by accident: it is a separate method for content block events.